**What must come first: sequencing an MCP rollout on Docker Compose**

Two ordering rules govern how a Model Context Protocol (MCP) server, a source of agent tools, is connected to self-hosted Claude Managed Agents. The certificate authority comes before the allowlist, and the allowlist comes before the agent.

**Stage one: trust.** This stage applies when your own certificate authority signed the MCP host's certificate. Save the authority's certificate as `ca.pem` and give it to your server before allowing the host. Docker Compose installs read it from the file named by `SSL_CERT_FILE` in `.env`, while Kubernetes installs use the ConfigMap named by `server.trustedCA.configMapName`.

On Docker Compose, a variable that is already set means adding the certificate to the file it names. With the variable unset, put `ca.pem` beside `docker-compose.yml` and run `chmod go+r ca.pem`. Uncomment the mount to `/etc/cma-server/ca.pem`, and add it to the `cma-server` service's own `volumes:` list if one exists. Set `SSL_CERT_FILE=/etc/cma-server/ca.pem` in `.env`, then recreate the container:

```bash
docker compose up -d --force-recreate cma-server
```

Run that command from a terminal free of `ANTHROPIC_`, `CMA_`, `SSL_CERT_`, and proxy variables, and reuse the `COMPOSE_FILE` value or `-f` options that started the stack.

**Stage two: allow.** Enter the exact hostname under `mcp.allowed_hostnames` in the settings file, including the port when the host runs other services. Apply the change.

**Stage three: attach.** Add the MCP server's URL to the agent with the MCP connector. Skipping ahead to this stage makes the save fail with a `400` error: `MCP server URL host "{host}" is not allowed`.